**Q: We're a software vendor building a backend that administers Zoom users and meetings. Which Rivet clients fit, and how does it log in?**

The closest match in the rivet-sdk skill of the partner-built Zoom plugin (anthropics/knowledge-work-plugins) is the "ISV Admin Automation Service" scenario, where ISV means independent software vendor. It names two core Rivet modules, `UsersS2SAuthClient` and `MeetingsS2SAuthClient`, and one optional module, `AccountsS2SAuthClient`.

Authentication is S2S OAuth, meaning server-to-server OAuth, which matches the `S2SAuth` part of each client name. The skill lists a missing `accountId` or stale S2S credentials among the risks for this kind of service, so both deserve attention when the clients are configured.